# Exercise: find four errors in an MCP tunnel certificate plan

A Claude Enterprise team deploys an MCP tunnel to Kubernetes with "Your own server certificate", the option where you run a certificate authority (CA) dedicated to the tunnel and issue the proxy's certificate yourself. The tunnel's page shows `abc123.tunnel.anthropic.com`, and the routes are `docs` and `search`. Here is their plan:

1. Create a self-signed root CA in the certificate system and save `ca.crt`.
2. Issue `tls.crt` and `tls.key` from an intermediate CA.
3. Name only `docs.abc123.tunnel.anthropic.com` in the certificate.
4. Check the server certificate, and add the CA with an Owner afterwards.
5. Deploy even if the check fails, and fix it later.

## Answers

Step 1 stands, provided the root meets all the CA certificate requirements and serves this tunnel alone.

Step 2 is wrong, because the pair is issued directly from the root CA and must meet all the server certificate requirements.

Step 3 leaves out a route. Name each route's hostname, which adds `search.abc123.tunnel.anthropic.com`, or name the wildcard `*.abc123.tunnel.anthropic.com`.

Step 4 is reversed. The new CA is added with an Owner after issuance, and the check follows. Under "Your own CA", by contrast, the CA is added right after it's created.

Step 5 ignores a gate. The certificates are created and checked before deployment, and work continues only on a pass. The team then replaces the `certificates` block in `values.yaml`:

```yaml
certificates:
  serverCertSecret: tunnel-tls
```

In the directory with the certificate and key, they create the Secret:

```bash
kubectl -n mcp-tunnel create secret generic tunnel-tls \
  --from-file=tls.crt --from-file=tls.key
```